**How does Cox Communications stop two teams from building the same AI tool?**

It gets the teams talking before any building starts. Eric Pace, Head of AI at Cox Communications, said in a June 25, 2026 Q&A with Anthropic that the company brings people together and tells them: "before you build the thing, go talk to the team that already built it, and you can both use it." Pace described this practice as part of how Cox avoids disconnected AI projects among its 15,000 colleagues, along with a funnel that lets the company gate use cases.